**Q:** Omit a key vs. send `null` in a `multiagent` update. Same thing?

**A:** They do different things. In Claude Managed Agents (beta), when `agents.update()` sends a `multiagent` block of type `multiagent_20261001` to an agent that already has that type, the block is merged into the stored one, level by level. A key you omit keeps its stored value. A key you send as `null` goes back to its default, and so does every key inside it. Every object you send needs its `type`, nested ones included.

This fragment resets `workflows` and everything inside it to the defaults, and the block's other keys keep their stored values:

```json
{
  "multiagent": {
    "type": "multiagent_20261001",
    "workflows": null
  }
}
```

The default for `workflows` is enabled.